A 3D-printing shop runs the sandbox for its Claude Managed Agents slicing assistant on a machine beside the printers. Its developer is about to write a loop from scratch that checks for pending work and handles each item.

Self-hosted sandboxes in Claude Managed Agents already come with pieces for this job. In code, the names to use are `EnvironmentWorker.run` and `handle_item`, `environments.work.poller` (with `drain`), and `beta_agent_toolset`. From a terminal, Anthropic's `ant` CLI, which exposes API resources as subcommands, offers two worker commands:

```
ant beta:worker poll
ant beta:worker run
```

Webhook-driven wake is also part of the self-hosted design, so the shop can have a webhook wake its worker. The Self-Hosted Sandboxes documentation under `https://platform.claude.com/docs/en/managed-agents/` on platform.claude.com covers each of these, and is where to get exact signatures before writing the worker.